**Specialization and escalation compared**

Specialization and escalation are two patterns for multiagent work in Claude Managed Agents (beta). Specialization routes work to agents whose system prompts and tools focus on one domain, such as a security agent or a documentation agent, so that no single agent carries every capability. Escalation consults a more capable agent or model on a subset of complex subtasks. To consult a model, give the session an advisor, a model that the session's primary thread can ask mid-turn. Advisor models are not available on Amazon Bedrock.